Approval comes first: PaidSync.ai's listing says its skills ask the user to approve before making any change. A user can supply Ads Manager exports for the skills to work from, or let them operate live through the bundled PaidSync connector. This choice between exports and a live connection belongs to the Claude marketplace plugin called Meta Ads Skills by PaidSync.ai, which covers Facebook and Instagram advertising.